Regulated work such as insurance demands a model that flags uncertainty and asks rather than guesses, and Claude does this better, in the judgment of one insurance technology executive. He credited Anthropic as a company that "engineers safety into the model versus bolting it on as some kind of afterthought," and said, "Claude reasons in language a client can read, defend, and audit." The speaker was DXC Technology's Bill Pieroni, quoted in Anthropic's DXC case study, where no particular Claude version is named.